Marek is writing his own parser for streamed Claude API responses so that text appears word by word in a chat window. His code looks for `text` at the top of each incoming event and finds nothing there.

He is reading the wrong level of the event. A text delta event carries a new piece of streamed text. According to a reference answer in the Claude Cookbook guide on retrieval augmented generation (July 2, 2024), its two required top-level fields are `index` and `delta`. The `type` and `text` values sit inside `delta`. This sketch shows only those fields:

```json
{
  "index": 0,
  "delta": {
    "type": "text_delta",
    "text": "Hello"
  }
}
```

Marek's parser should read `index` first, then open `delta` to get `type` and `text`. Treating `type` and `text` as the required top-level fields is a mistake, and it also overlooks `index`.